# Environments in Claude Managed Agents

An environment in Claude Managed Agents is the configuration of the sandbox where an agent's tools execute. It is separate from the agent config, which holds tools, skills, model and system prompt. Environments are shared across agents, so a team adding a second or third agent should first check whether an existing environment can serve it before creating another.

Two choices shape an environment. The first is where tools run. With `cloud`, Anthropic provisions a sandboxed container for each session, and this is the choice for ordinary jobs. With `self_hosted`, the developer's own worker executes the tools. Three signals point toward `self_hosted`: the tools have to run on the developer's infrastructure, secrets cannot leave that infrastructure, or the job depends on binaries or data that the cloud container won't have. When none of the three applies, `cloud` is the answer.

Claude Platform on AWS differs on two points for the self-hosted case. The worker there authenticates with IAM in place of an environment key, and sessions there cannot attach memory stores.

The second choice is `networking`, which controls the hosts that can be reached. It should be written out explicitly in the environment config and not left to the API default. The preferred value is `limited`, opened only as far as the job requires, for instance through an `allowed_hosts` list of named hosts. The other value, `unrestricted`, is reserved for an agent that has to reach hosts nobody can list in advance. An agent that talks to two known services belongs under `limited`, since both can be named ahead of time.